**Typing my client model for Claude's Files API file objects. Is `expires_at` optional, nullable, or both? What format?**

Treat it as always present and nullable, provided your requests omit the `files-api-2025-04-14` beta header. In that case every file object includes `expires_at`. Its value is an RFC 3339 timestamp marking when the file expires, or `null` when the file was uploaded without an expiration.

Requests that still send `anthropic-beta: files-api-2025-04-14` get the beta response shape, and that shape never returns `expires_at`. If part of your codebase remains on the beta header, its type needs to allow for the field being absent, and a missing field there tells you nothing about whether the file expires.